**Staging fails, production doesn't: AWS accounts**

A company opened its staging AWS account for Claude in September 2026, while its production account had called Claude on Amazon Bedrock since before August 31, 2026. Both send Claude Opus 5.5 thinking blocks after editing an earlier message, leaving `prefix_mismatch_behavior` (beta) unset. Staging gets a 400 error; production can get that error or none. The deciding factor is whether the account first used any Claude model on Bedrock on or after August 31, 2026. This rule for prefix check failures also covers Claude Fable 5.1, Sonnet 5.5, and Haiku 5.5.